To see how much each group in a Claude Enterprise organization uses and costs, an admin has three routes. Usage and cost split by group come from the Analytics API. A group filter in the analytics dashboard exists in the Skills view. For any other group-level question, the admin starts from the spend CSV, which is organized by member and not by group, and joins it to the organization's group mapping, which shows the group each member belongs to.